# Briefing: Vuetify0 coverage in Vuetify MCP

**Subject.** Vuetify0, abbreviated v0, is the headless composable and component surface in the Vuetify ecosystem. Vuetify MCP, the ecosystem's official hosted Model Context Protocol (MCP) server, makes it queryable by AI agents.

**Where it sits in the server's scope.** Vuetify0 is one part of what the server delivers live to MCP clients, a group that includes Claude, Cursor, Grok and others. The rest consists of Vuetify 3/4 component and directive APIs, guides for installation and features, FAQs, release notes and v3→v4 upgrade guidance.

**Tools.** Five tools are dedicated to Vuetify0. Three are lists and two are guides:

```
get_vuetify0_component_list
get_vuetify0_composable_list
get_vuetify0_exports_list
get_vuetify0_component_guide
get_vuetify0_composable_guide
```

Components and composables each have both a list tool and a guide tool, and exports have a list tool.

**Recommended use.** According to the server's listing on the Claude marketplace, an agent can "pull a v0 selection/form primitive before inventing one." That example sits under a broader recommendation in the listing, which is to use Vuetify MCP when an agent needs current Vuetify APIs instead of guesses tied to its training cutoff. The other examples given there are installing a Vite/Nuxt app the documented way, looking up VBtn props and migrating a v3 project.

**Connection.** A client reaches the Vuetify0 tools through the server's hosted endpoint at `https://mcp.vuetifyjs.com/mcp`, using streamable HTTP.